**Why would a library between my app and the Claude API care whether it has heard of Claude Opus 5.6? Isn't the model name just passed along?**

Not always. Some frameworks and gateways adapt each request according to the model ID. When such a release doesn't recognize `claude-opus-5-6`, two things might happen. It might reject the ID outright, or it might send settings that Claude Opus 5.6 rejects, even though your own code never set them. Sampling parameters like `temperature` are one kind of setting that Opus 5.6 refuses. If your framework or gateway adjusts requests by model ID, confirm that the release you run recognizes the Claude Opus 5.6 ID before you route traffic to it.